Before pitching her idea at a department seminar, an assistant professor debates whether to hide the weak spots. A colleague suggests she cut every uncertain step so the plan looks safe.

The risk assessment skill in Anthropic's bio-research plugin argues against both moves. Under "Be Candid About Risk," it holds that acknowledging risk when presenting ideas makes the case more convincing, not less. Under "No Risk, No Interest," it says the goal isn't zero risk but "understood, quantified, manageable risk." The reasoning is that risk-free projects tend to be incremental.

In practice, the professor keeps the ambitious steps and shows them openly. She can list each assumption, score it from 1 (very likely) to 5 (very unlikely) as the skill does, and explain how she will test and manage the highest scores.